**Every time I open a chatbot to plan a class, I end up re-explaining who my students are and how I like to teach. Is there a course that shows a better way?**

"AI Fluency for educators" on Claude Academy addresses this with what it calls a teaching context document. Participants learn to build one document that captures three things: their pedagogical values, their constraints, and their student profile. The document is designed to be reusable, so you write down your teaching situation once and draw on it again. The course also teaches you to create slides, study guides, exercises, and assessments through AI collaboration grounded in the context you have established.